**Before hiding a Claude Enterprise plugin through the Plugins API, should I save its current availability so I can write it back afterward? It has never had a setting of its own.**

In that case you don't need to write a value back. A plugin without its own organization-wide installation setting inherits the default of its marketplace. When you set an organization-wide value such as `not_available` with `POST /v1/organizations/plugins/{plugin_id}/installation_settings/{target}`, the plugin gains a setting of its own.

To undo that, remove the organization-wide setting with `DELETE /v1/organizations/plugins/{plugin_id}/installation_settings/{target}`, and the plugin returns to the marketplace default. Both calls use the `write:plugins` scope. Installation settings apply to organization-owned plugins, and a group's setting still overrides the organization-wide value for that group's members.